**Allow local MCP servers**, when turned off in the Enterprise Admin Console, doesn't stop every local server in Claude Code. The local servers on the `allowedMcpServers` list in the computer's managed settings keep running for a signed-in developer, with or without `allowManagedMcpServersOnly`. The exceptions are a console JSON that has its own `allowedMcpServers` list and a filled-in **Allowed plugin MCP servers** field. Before Claude Code 2.1.337, the computer's list stops applying at sign-in unless the computer also sets `allowManagedMcpServersOnly`.